After approving quote request drafts for two plating shops, a sourcing manager named Ravi remembers a third shop he met at a trade show. He wonders whether his earlier approval stretches to cover it.

It does not. Under the send gate of the supplier-quote-request skill in the Claude for Manufacturing plugin, the rule reads: "A yes covers the drafts shown, to the suppliers shown." The send gate is the step that keeps sending in the buyer's hands, and Ravi's yes applied only to the two emails he saw, addressed to those two suppliers.

The third shop is a supplier added later, so the skill has Claude write it a separate draft and show that draft to Ravi before recording anything about the shop. Ravi then sends that email himself, as he does with the others.